To print a tool's input live with the Claude API Python SDK and then read the finished value, loop over the stream for `input_json` events and fetch the final message:

```python
make_file = {
    "name": "make_file",
    "description": "Write text to a file",
    "eager_input_streaming": True,
    "input_schema": {
        "type": "object",
        "properties": {
            "filename": {"type": "string"},
            "lines_of_text": {"type": "array"},
        },
        "required": ["filename", "lines_of_text"],
    },
}

client = anthropic.Anthropic()
with client.messages.stream(
    model="claude-opus-5-6",
    max_tokens=65536,
    tools=[make_file],
    messages=[{"role": "user", "content": "Write a long poem to poem.txt"}],
) as stream:
    for event in stream:
        if event.type == "input_json":
            print(event.partial_json, end="", flush=True)
    final_message = stream.get_final_message()

for block in final_message.content:
    if block.type == "tool_use":
        print(f"Complete tool input: {block.input}")
```

The fragments arrive unbuffered because the tool sets `"eager_input_streaming": True` beside `name`, `description` and `input_schema`, which turns on fine-grained tool streaming.